**Archiving a Managed Agents memory store first and then destroying it with Terraform should delete it cleanly, right?**

No, that order leaves it behind. Once someone archives a memory store outside Terraform, the Anthropic Terraform provider stops managing it. A later `terraform destroy` reports success, but the store still exists, along with any documents that were in it.

Removing it is a two-step job through the API rather than Terraform:

1. List memory stores with `include_archived`, and find the archived store's ID in the results.
2. Delete the store by that ID.

So treat a successful destroy as no evidence that an archived store or its documents were removed.